**Q: We have a codebase that mixes sync and async Claude clients. Upgrading to `anthropic` 1.x in Python, how can I tell, for a given `.with_raw_response` result, whether `parse()` needs awaiting?**

Use either of two signals. First, find the client that the `.with_raw_response` accessor hangs off: if it is `AsyncAnthropic` or another `Async*` platform client, the body reads (`parse()`, `json()`, `text()`, `read()`) are coroutines. Second, look at the request itself: an `await` on the `.with_raw_response...(...)` call marks it as async.

```python
raw = await client.messages.with_raw_response.create(...)  # awaited call
message = await raw.parse()
```

The enclosing function alone does not settle it. An `async def` can use a sync client, and in that case `raw.parse()` stays unawaited in the `anthropic` Python SDK 1.x.